The week his bookkeeping product went public, a founder found that every routine matter waited for him personally. The company moved only as fast as he could look at things. He wants a way of running the business in this phase that does not depend on his watching each task.

"The founder's playbook: Building an AI-native startup," published by Anthropic on May 14, 2026, includes material for this point in a company's life. The playbook divides the startup lifecycle into four stages: Idea, MVP, Launch, and Scale. For the third stage it offers a Launch-stage operating system, meaning a way of running the company, that replaces founder attention with agentic workflows. Agentic workflows are processes in which AI agents carry out the steps. This fits Anthropic's broader claim that the founder's role is shifting from individual contributor to orchestrator.